Three sets of terms are worth pulling up when a procurement team asks what governs a safeguards rollout on Claude Platform on AWS: the Service Specific Terms, the Commercial Terms of Service, and the Internal use only terms. They are examples of the customer's agreement with Anthropic, and that agreement is the basis on which Enterprise Frontier Safeguards (EFS) is made available. The team should also record that EFS is still a beta feature.